**Troubleshooting manual refusal retries on the Claude API**

These entries cover applications that detect a refusal (a declined request) in their own code and resend it to another Claude model, for example from `claude-haiku-5-5` to `claude-sonnet-5-5`.

**The retry fails validation on the second model.** A retried request gets no special treatment: the fallback model checks it in the usual way. Review the settings carried over from the first attempt and change any that do not fit the model now receiving them.

**The retry incurs a cache write.** Expect a cold start. The prompt gets written to the second model's cache when the retry runs. Where the model returns a token, redeem fallback credit to avoid paying for that write.

**Later turns go back to the model that refused.** The application has probably lost track of which model answered. Read `response.model` from the successful response, persist it with the conversation record, and use it for each following turn.

**You cannot tell whether the fallback ran.** In the Python SDK, add this line after the loop:

```python
print(response.model, response.stop_reason)
```

If Claude Haiku 5.5 declined and Claude Sonnet 5.5 took over, the output reads `claude-sonnet-5-5 end_turn`.

**The refused request had Resumable Messages turned on.** The simple model-by-model loop is not meant for this case. Switch to the dedicated procedure for refusals and fallback with Resumable Messages.